**We call Claude directly and also through Amazon Bedrock. I assumed the allowed IP ranges we set in the Claude Console protect both paths. Do they?**

That assumption doesn't hold. The Claude Platform IP allowlist (beta) checks requests to covered Claude API endpoints, such as Messages, but it has no effect on these four offerings:

- Claude in Amazon Bedrock
- Claude Platform on AWS
- Claude Models on Google Cloud
- Claude in Microsoft Foundry

So your direct calls to covered endpoints are compared with your IP ranges, while the Bedrock traffic isn't. Note that Claude Platform on AWS is on the excluded list as well, even though it has "Claude Platform" in its name.